**After a client restart, the stream has a gap**

Whatever happened while your process was down won't be replayed when it opens the stream of a Claude Managed Agents (beta) session again. You also can't ask for the session's workflow runs, the background executions of the agent's programs, because no endpoint lists them. Fill the gap from the session's event history. Keep requesting pages, handing `next_page` back as `page` (CLI `--page`, C# and Go `Page`), for as long as it is present and not `null`. Narrow the results by naming each needed event type in the `types` filter.